**Which schema formats can describe a tool's arguments with the Anthropic TypeScript SDK's helpers, and what do I import for the Zod one?**

Two formats are accepted. The SDK's tool helpers, which create and run tools in the Messages API, let you describe a tool's input with a Zod schema or with a JSON Schema. Choose whichever your codebase already has.

Going with Zod takes two imports. The `betaZodTool` helper comes from a beta helpers path inside the SDK package, and `z` comes from the `zod` package:

```typescript
import { betaZodTool } from "@anthropic-ai/sdk/helpers/beta/zod";
import { z } from "zod";
```

You then build the schema with `z`, for example `z.object({ location: z.string() })`, and pass it as the `inputSchema` of `betaZodTool`. Tools defined this way are run with `client.beta.messages.toolRunner()`.